**The six `memoryStores.*` permissions, sorted by role**

`memoryStores.*` is the family of Google Cloud IAM permissions that Claude Models on Google Cloud (Anthropic managed) checks on memory store routes. It has six members. `memoryStores.get` and `memoryStores.list` (`GET /v1/memory_stores`) belong to all three predefined roles: `roles/claude.admin`, `roles/claude.user` and `roles/claude.viewer`. Only Admin and User hold the other four:

- `memoryStores.create`: `POST /v1/memory_stores`
- `memoryStores.update`: changes to a store and its memories
- `memoryStores.archive`: `POST /v1/memory_stores/{memory_store_id}/archive`
- `memoryStores.delete`: `DELETE /v1/memory_stores/{memory_store_id}`